The integration-management skill, in the corporate-legal plugin of Anthropic's claude-for-legal repository, gives a specific instruction on rep and warranty survival expiry. It notes that general, fundamental and tax representations typically have different survival periods. Claude is therefore told to pull each survival period that the purchase agreement defines and record them separately. The skill's warning is explicit: "Do not assume a default."